A window of opportunity opens when an account drops a competing product from the set of tools it uses, and that event is ranked very high priority. More general changes to the tech stack point to a possible need for new integrations. A jump in website activity suggests the account is actively doing research. The Common Room signals guide (signals-guide.md, in the account-research skill of the Common Room plugin) lists all three among its 3rd-party intent signals.